Priya plans conferences, and she drafts her vendor comparisons in Claude Desktop. Whenever a task needs a venue's website, she flips to Chrome, copies the details, and flips back to paste them in. By afternoon she has lost track of which tab held which price.

Installing Claude in Chrome alongside Claude Desktop removes the back and forth. Claude in Chrome is a browser extension that allows Claude to read, click, and navigate websites for a user. People who have both installed get the option to start a task in the desktop app and let it handle the work in the browser, without switching windows.

Priya can install the extension from the Chrome Web Store once it is enabled for her organization. On Team and Enterprise plans, an owner controls whether the extension is available and which sites Claude can access.